A coding-assistant reseller wrote a fallback: whenever a customer's charge is refused, resend the request at the reseller's own expense. The fallback fails with `403 linked_billing_required`.

The reseller uses linked billing, a beta part of Claude Platform OAuth in which Claude API requests are charged to a customer's linked Claude organization. This error means Anthropic has limited the reseller's organization to billing customers. It can't pay for requests itself, so `bill_to: "self"` doesn't work for it.

The first cause to check is a request that doesn't bill a customer: it neither sets `bill_to: "user_profile"` in `billing_policy` nor uses a customer's access token. The fix is to send the request as one the customer pays for. Requests that send `billing_policy` need the beta header `user-profiles-billing-2026-10-01`, and `bill_to: "user_profile"` needs the profile ID in the `anthropic-user-profile-id` header unless a customer's access token is used.